**Getting Claude to answer without changing any Claude Tag setting**

A team that sees "Claude doesn't respond in channels that include guests" in Slack may want replies back with no effect on other channels. Changing the guest setting reaches every guest channel its scope covers, but there is a route that alters no configuration at all. The team can continue the discussion in a guest-free channel, or open Channel details -> Members, filter by "guests", and remove those guests from the channel.